Someone with the Workspace User or Workspace Billing role in a workspace can't send Messages requests there. If their Developer API key is used for such a call, with `anthropic-workspace-id` pointing at that workspace, the Claude API refuses it. Any request that the key owner's role in the named workspace doesn't permit meets the same result: status 403, type `permission_error`, and a message such as `The account linked to this API key does not have permission for this endpoint.`